**The screen-to-screenshot ratio in Claude's computer use tool**

The screen-to-screenshot ratio is the number an application multiplies Claude's coordinates by before clicking. The computer use tool reports positions in the pixel space of the screenshots it was given, so a display of another size needs the conversion. With a 1920x1080 screen and 1280x720 screenshots, the ratio is 1.5, and a returned point of `[500, 300]` becomes 750, 450 on the screen. Skipping this step yields clicks that are consistently offset in one direction. On macOS Retina displays, the 2x device pixel ratio must be accounted for as well.